**Annotated command: a filtered Activity Feed call, piece by piece**

The curl command below asks Anthropic's Compliance API Activity Feed for two event types, file uploads and chat creations, from April 1, 2026 onward.

```bash
curl --fail-with-body -sS -G \
  "https://api.anthropic.com/v1/compliance/activities" \
  --data-urlencode "activity_types[]=claude_file_uploaded" \
  --data-urlencode "activity_types[]=claude_chat_created" \
  --data-urlencode "created_at.gte=2026-04-01T00:00:00Z" \
  -H "x-api-key: $ANTHROPIC_COMPLIANCE_ACCESS_KEY" \
  -H "anthropic-version: 2026-10-21"
```

**The two `activity_types[]` lines.** Each wanted type gets its own copy of the parameter: `claude_file_uploaded` for uploads and `claude_chat_created` for new chats.

**The `created_at.gte` line.** It sets the start of the time window at `2026-04-01T00:00:00Z`.

**The `x-api-key` header.** It carries the key, read here from an environment variable. The value can be a Compliance Access Key (`sk-ant-api01-...`) or an Admin API key (`sk-ant-admin01-...`), provided that the key holds the `read:compliance_activities` scope.

**The `anthropic-version` header.** Its value is `2026-10-21`.

**What the command omits.** No `limit` is given, so the response is capped at the default of 100 activities. Adding `--data-urlencode "limit=5000"` requests the largest page allowed, and `limit=1` is enough for a quick look at a single entry.

**Where the command does not apply as written.** The host and key shown are for `api.anthropic.com`. On Claude Models on Google Cloud (Anthropic managed) and on Claude Platform on AWS, use that platform's base URL and credentials in place of a key.